**Q: Claude Cowork says it's done. I'm used to copying the answer out of the chat window and pasting it into a document. Is that how I get my result here?**

There's no need to copy it out. In Claude Cowork, the finished deliverable is the artifact, not the chat. Claude makes changes to the files on your computer, such as those in the folder you chose for the task in the desktop app.

When Claude is done, you have two ways to see the result. You can preview the file in the app, or you can open it from your folder, where the file is also located. Your job at that point is to review it the way you'd review a colleague's work.